**Argo CD and rolling back self-hosted Claude Managed Agents**

*Argo CD manages our Kubernetes deployment. Anything to watch for when I scale things down to redeploy the old release?*

Yes: disable automated sync before you start. A tool such as Argo CD can otherwise revert the changes you make and bring back the components you've stopped, and a redeploy involves stopping both the dispatcher and the servers.

Two conditions have to hold before you switch sync on again. Everything must be running once more, and the source that the tool syncs from must match what you deployed during the rollback. Until both are true, leave automated sync off. The same applies to any comparable tool that manages the deployment.